**Fitting status line output to the terminal width in Claude Code**

A script that prints Claude Code's status line needs to know how much room the terminal offers if its output is to fit. Release 2.1.153 supplied that information through the environment, so that scripts can size what they print to the terminal width. The variables that status line commands started receiving in that release are `COLUMNS` and `LINES`.